**Minimum SDK versions for the typed `auto` policy in Claude Managed Agents**

Four version numbers decide whether a typed SDK can express the Claude Managed Agents `auto` permission policy, which lets the server evaluate each tool call. A project on an older release can upgrade, or construct the request through cURL or `ant`. Each minimum version leads to its own syntax:

- PHP 0.48.0 or later: `permissionPolicy: BetaManagedAgentsAutoPolicy::with()`
- Go 1.72.0 or later, inside the `PermissionPolicy` union: `OfAuto: &anthropic.BetaManagedAgentsAutoPolicyParam{}`
- Java 2.63.0 or later: `.permissionPolicy(BetaManagedAgentsAutoPolicy.builder().build())`
- C# 12.48.0 or later: `PermissionPolicy = new BetaManagedAgentsAutoPolicy()`